A freelance developer has been hired to extend a client's chat front end with one more operation on their hosted agents. She needs to know which files to touch.

The client runs the TypeScript MCP server for Claude Managed Agents from anthropics/claude-quickstarts (`managed-agents/mcp-server-typescript`), which turns Managed Agents endpoints into MCP tools. Exposing another endpoint takes two changes: a function in `src/managed-agents.ts`, and a registration in `src/tools.ts` that declares the tool's scope. The scope matters because `src/tools.ts` runs the allowlist check in `src/scope.ts` from the scope each tool declares at registration. A tool whose scope doesn't match its schema throws when the server starts. Because `src/tools.ts` serves both transports, the stdio server and the HTTP server share the same tool set.